A general counsel (GC) has moved from a listed company to a privately held one and wonders whether he should switch on the same parts of his legal plugin as before.

The README of the Corporate Counsel Plugin (`corporate-legal`, in Anthropic's claude-for-legal repository) maps roles to its modules, the practice areas that a user can activate. A GC at a public company uses M&A, Public Company, and Board & Secretary. A GC at a private company uses M&A, Board & Secretary, and Entity Management. For this GC, Public Company drops out and Entity Management comes in. The other roles are narrower or more open: in-house M&A counsel use M&A alone, a corporate or assistant secretary uses Board & Secretary alone, and legal ops or a solo GC mix and match whichever modules apply.